One typo in a board game's rulebook is making a rules-helper bot quote the wrong hand size. The PDF was uploaded months ago under the name "draft3", and the developer is hunting for an edit call to fix the text and tidy the name.

No such call exists in the Claude Files API. A file cannot be modified or renamed after upload. To change the content, the developer uploads a new file and deletes the old one.

In practice, the corrected PDF is uploaded under the desired name, the `id` from the upload response replaces the old `file_id` in the bot's `document` blocks, and the outdated file is then removed. With the Python SDK:

```python
client.files.delete(old_file_id)
```

The HTTP form is `DELETE /v1/files/{file_id}`. Deleted files cannot be recovered, so the bot should be pointing at the new rulebook before the old one goes.